**Questions and answers: working on an existing Base44 app from Claude**

**What is Base44?**
Its listing in the claude.com marketplace describes Base44 as an app builder powered by AI, one that "turns ideas into production-ready apps, faster." A Base44 connector makes it available inside Claude.

**Is the connector limited to starting new apps?**
No. The listing names three things that a user can do with an app that already exists: query the app's data, update its entity schemas (the definitions of how its data records are structured), and iterate on the project. It says that all three happen without the user ever leaving Claude.

**Which tools does the Base44 connector provide?**
Five are listed:

```
create_base44_app
edit_base44_app
list_user_apps
list_entity_schemas
query_entities
```

**Do all of the tool names mention Base44?**
Two of them do, `create_base44_app` and `edit_base44_app`. The remaining three, `list_user_apps`, `list_entity_schemas` and `query_entities`, refer to user apps, entity schemas and entities.

**Does the listing explain the inputs of each tool?**
It does not. The marketplace entry shows the five names under the heading "Tools" and gives no parameters or individual descriptions for them.

**Whose claim is "production-ready"?**
The phrase belongs to the Base44 listing. It is part of how that entry presents Base44 as an AI-powered app builder, in a sentence that also invites users to make Base44 a native part of their AI workflow.